An artifact, as Kevin Martin defines it in the claude.com article "How the Claude Code team uses Artifacts" (December 16, 2026), "is anything Claude makes for you." The definition is broad: an artifact can be a document, a dashboard, a prototype, or a small interactive tool. The Claude Code team's own examples include a project tracker, a meeting brief, a rollout timeline and a standing dashboard.